Claude Cowork prompts take more upfront work than chatbot prompts do, and people used to prompting a chatbot will notice the difference. The trade is in the timing of the back-and-forth. With Cowork, more of it happens before Claude starts on the task, instead of being spread across five rounds of "actually, can you also..." after the first response.